Hikers chatting with a trail companion on Claude Sonnet 5 walk for twenty minutes, then ask a question at the next junction. That first answer lags, while the follow-ups are quick. The developer has been covering it with a longer loading animation.

The pattern fits an expired prompt cache. On the Claude API, a stored prompt prefix lasts 5 minutes or 1 hour, and a request that finds it still stored (a warm cache) reads it instead of writing it anew. In Anthropic's pause measurements on Claude Sonnet 5 and Claude Opus 5, the turn after a pause kept its warm-cache latency on the 1-hour setting. Setting the 1-hour duration from the conversation's first request covers a twenty-minute walk. The 1-hour setting has a higher write price, and this latency finding was reported for those two models.